Claude Opus 4.8, Claude Opus 4.7, Claude Opus 4.6, and Claude Opus 4.5 are the Opus models that support service tiers through the Messages API on the Claude API. Service tiers are a legacy feature that includes Priority Tier, under which requests are prioritized over all others. Using Priority Tier with one of these Opus versions also takes an existing commitment for that version, and Anthropic no longer offers commitments for sale.